**Viewing the card of a server you are connected to**

Once you are connected to a remote MCP server over SSE or Streamable HTTP, the MCP Inspector web client (version 2.21.0 and later) can show that server's Server Card, the JSON document describing how to connect to it. The lookup has two steps: the card source recorded at import comes first, and `<server URL>/server-card` is the fallback. To see the result, open **Connection Info** and look among its collapsible sections for the one named **Server Card**, which starts with the **Run hosting checks** and **Refresh** buttons.